Marcus runs a team that makes outbound calls for a solar installer. He wants to know whether, from inside Claude, he could line up numbers to be called, see what is waiting, and label calls afterward.

The Allo plugin on the Claude marketplace, whose listing calls it an AI-powered sales communication connector, names four call and dialing tools:

```
allo_add_call_tags
allo_add_to_dialing_queue
allo_get_dialing_queue
allo_get_call_flow
```

Two of the names concern the dialing queue, one that adds to it and one that gets it. `allo_add_call_tags` concerns tags on calls, and `allo_get_call_flow` concerns the call flow. Allo's listing also says users can pull call transcripts and recordings directly from Claude. Marcus can find the plugin at claude.com/marketplace/plugins/allo.